After updating his team's machines, a research lab's systems administrator notices that a home-directory override he distributes from the claude.ai console is missing right after launch.

The explanation lies in how Claude Code handles server-managed settings, the centrally delivered configuration for Teams and Enterprise plans. Claude Code caches the settings and withholds certain variables from the cached `env` block until the server confirms the payload. In v2.1.223 or later, the withheld set also covers credential-source and configuration-directory selectors:

- Workload Identity Federation variables, such as `ANTHROPIC_FEDERATION_RULE_ID` and `ANTHROPIC_IDENTITY_TOKEN`
- The profile and configuration-directory selectors `ANTHROPIC_PROFILE` and `ANTHROPIC_CONFIG_DIR`
- The operating-system directory variables `HOME`, `XDG_CONFIG_HOME`, `APPDATA`, and `USERPROFILE`

His cached `HOME` value therefore stays withheld until a settings fetch succeeds. Endpoint-managed settings, meaning those placed on the device by MDM or `managed-settings.json`, are outside this rule.